On Friday afternoon a media planner is still merging spreadsheets for a client meeting, and he asks a colleague whether large agencies lose this much time too.

JAKALA did, according to Anthropic's case study of the Milan data and AI company. The problem was clearest in its Activation business, which runs media, campaign, and engagement delivery for global clients. Before JAKALA adopted Claude, senior planners on multi-market accounts spent 40 to 60 percent of the week assembling data, building reports, and stress-testing hypotheses rather than making decisions. A complete optimization loop on a complex multi-channel account took 5 to 7 working days. That loop meant pulling data from 8 to 12 systems, consolidating it by hand in business intelligence tools, running scenarios, building a deck, and presenting it to the client. Each iteration capped how fast ROI could improve.